Years of word processors left Jonas, a product manager, pressing Ctrl+S by reflex. In Claude Code's chat input that keystroke triggers the default `chat:stash` action, and he wants it switched off without assigning anything new.

Claude Code removes a default shortcut when its action is set to `null` in the keybindings file. Jonas runs `/keybindings` to open `~/.claude/keybindings.json` and adds an entry under the `Chat` context, which is the main chat input area:

```json
{
  "bindings": [
    {
      "context": "Chat",
      "bindings": {
        "ctrl+s": null
      }
    }
  ]
}
```

The edit applies without restarting Claude Code. The same `null` value unbinds chords, which are space-separated keystroke sequences such as `ctrl+x ctrl+e`. A few shortcuts are reserved and cannot be rebound, including Ctrl+C for interrupt and Ctrl+D for exit.